**We ship one agent to several clouds and want a single Claude model whose progress updates work everywhere, Azure included. What are our options?**

Pick Claude Opus 5.5 or Claude Sonnet 5.5. They're the only two models listed for progress updates, Claude's short notes between tool calls, on every supported platform.

Microsoft Foundry (hosted on Azure) sets the tightest limit, with beta support on just three models: Claude Opus 5.5, Claude Sonnet 5.6 and Claude Sonnet 5.5. Sonnet 5.6 drops out of the common set because Amazon Bedrock's Messages API doesn't list it. On each platform the feature is a Messages API beta, enabled by setting `thinking.display` to `"updates"` and sending `thinking-display-updates-2026-08-18`.